A Claude Cowork prompt for journal entries works best when it names every part of the output. Asking for Dr/Cr (the debit and credit), a memo and a support reference leaves the drafted entry one review away from posting. In an intercompany reconciliation the request can be phrased as "For every true break, draft the journal entry with Dr/Cr, memo, and support reference."